A regional sales manager named Tomás needs a quarterly review with a few tables and charts. His director works in PowerPoint, his analyst prefers Google Slides, and he presents from Keynote. He wants one deck that all three of them can open.

Brightdeck, a presentation plugin in the Claude marketplace, addresses both parts of his problem. According to its listing, the user describes the deck they need, and Brightdeck generates a designed presentation containing tables, charts and illustrations. The listing also says the result exports to native PowerPoint (.pptx) and is "fully compatible with PowerPoint, Google Slides, and Keynote."

Tomás therefore describes the review he wants inside Claude, lets Brightdeck generate it, and exports a .pptx file. Going by Brightdeck's compatibility claim, that one presentation serves the director, the analyst and his own Keynote setup.